**Q: Finance wants a cost forecast for Claude Sonnet 5.6. Can I assume `high` effort thinks the same amount as it did on Claude Sonnet 5?**

A: That assumption isn't safe. An effort level, set with `output_config.effort` in the Messages API, might not produce the same amount of thinking on Claude Sonnet 5.6 as the same level does on another model. Build the forecast from measurements: run a sample of your own tasks at several levels and compare quality and cost for each. If the results show that only some turns in a conversation need more effort, you can change the level partway through with per-message effort. That feature is in beta and is available on supported platforms, so confirm that yours is one before you plan around it.